**Our old code has no local runtime, so its build check is red. I gather the code-modernization plugin can still do a rewrite. True?**

True, provided the target builds. In the `modernize-preflight` verdicts, `transform` and `reimagine` also need Check 3 (build toolchain) green for the target stack. A red legacy toolchain means Ready-with-gaps rather than Not ready, because equivalence falls back to recorded traces instead of dual execution.

As for the others, `assess`, `map` and `extract-rules` need Checks 1–2 (stack detection and analysis tooling) mostly green and few missing includes. `brief` needs no tooling, only the discovery artifacts, plus `DELTA_CATALOG.md` for a same-stack uplift. `harden` needs Check 2 plus any stack-specific SAST tooling found.